**I'm tweaking my system prompt wording in Claude Code, but the conversation seems to keep reusing a prompt it recorded earlier. How do I get it rendered anew each time?**

Use `--system-prompt-snapshot off`, which arrived in Claude Code 2.1.267. With it, the system prompt is rendered fresh on every request instead of being taken from the prompt recorded for the conversation. It is meant for iterating on prompt text.

That release also applied recording in more places, to improve prompt-cache stability. Subagents, and sessions started with `--system-prompt` or `--append-system-prompt`, were changed to record the system prompt and the tool definitions once instead of re-rendering them.